**Both environment types put memory under `/mnt/memory/`, so it's the same mechanism underneath, right?**

The paths match, but the mechanisms differ. In a Claude Managed Agents `cloud` environment, where Anthropic runs the container, Anthropic mounts each memory store at `/mnt/memory/<name>/` as a live FUSE mount.

In a `self_hosted` environment, where tools execute in your container, there is no live mount. The SDK's `EnvironmentWorker` (Python, TypeScript or Go) downloads each store to `/mnt/memory/<store-name>/` and then syncs it on an interval. What the agent reads and writes there is a working copy, while the store itself stays hosted by Anthropic. That difference has a practical side: if the worker is killed, the directory is left behind, and removing it discards any edits that hadn't synced. The `ant` CLI worker doesn't mount memory stores at all.